Two brothers who manage rental flats compared notes. Tomasz, on a personal Max plan, had taken over a web page from Claude to log in and then passed it back. Piotr, whose office pays for a Team plan, could not find anything like it and assumed he had missed a setting.

The difference is the plan. What Tomasz used is the cloud browser in Claude, a browser running on Anthropic's servers that a user can take control of and hand back. It is in beta and is rolling out gradually on Pro, Max, and Ultra plans, on web, desktop, and mobile. Free, Team, and Enterprise plans don't have it, so it isn't available on Piotr's Team plan. Because the rollout is gradual, someone on Pro, Max, or Ultra may also not see it yet.